`/standup` is a slash command in the engineering plugin of Anthropic's knowledge-work-plugins repository. It generates a standup update from the user's recent activity, such as commits, pull requests (PRs), tickets and chat. With tools connected, it pulls recent commits, PR activity and ticket updates. Without them, the user says what they worked on and the command formats that account. It can be typed with nothing after it:

```
/standup
```